Valuation and Company 101 take the largest shares of an initiating-coverage report's required visuals, at seven charts apiece. Financial Performance follows with six, Competitive & Market and Scenario Analysis have two each, and Investment Summary has a single chart. Those six groups add up to the 25 required charts that Task 4, Chart Generation, defines in the initiating-coverage skill of the equity-research plugin in anthropics/financial-services.